**I just made my first design system in Claude. How can I tell whether it works before showing anyone?**

Run a simple test yourself. The design system appears in your + > Design system menu as soon as it has content saved in it. Ask Claude for an ordinary deck and say nothing about the brand. If the deck looks like your company, the design system is working. When the result is close to your brand but not right, give Claude more examples: add finished decks or product screenshots, or sync from your code. After that, tell Claude exactly what to change. Design systems are in beta on Pro, Max, Ultra, Team and Enterprise plans.